The microsoft-docs skill is one of three skills included in the Microsoft Docs plugin for Claude, a plugin that connects Claude to official documentation on learn.microsoft.com. Its job is to guide documentation lookups. Those lookups cover four kinds of material: concepts, tutorials, configuration and best practices. The other two skills in the plugin are microsoft-code-reference and microsoft-skill-creator.